`ANTHROPIC_BASE_URL` and `ANTHROPIC_WEBHOOK_SIGNING_KEY` are environment variables that you set for self-hosted Claude Managed Agents (beta), each on a particular kind of host. `ANTHROPIC_BASE_URL` is optional, goes on the worker host, and overrides the default API endpoint. `ANTHROPIC_WEBHOOK_SIGNING_KEY` goes on a webhook handler host and verifies incoming webhook payloads.

```bash
# Worker host (optional)
export ANTHROPIC_BASE_URL="<your API endpoint>"

# Webhook handler host
export ANTHROPIC_WEBHOOK_SIGNING_KEY="<your signing key>"
```